**Getting a plugin version's content as bytes in Rust**

When a program needs the actual content of a specific plugin version belonging to an organization, the request goes to `GET /v1/organizations/plugins/{plugin_id}/versions/{version}/content`, a path identified by both the plugin and the version. The Anthropic Rust SDK delivers the response as a `ByteStream`. The beta method that makes this request accepts a `VersionDownloadParams` value and is named `download`, reached through `client.beta().organization().plugins().versions()`.

```rust
// download_params: VersionDownloadParams; returns ByteStream
client.beta().organization().plugins().versions().download(download_params).await
```